Nobody at a small kayak-rental outfit wrote down how its Idira setup was configured, and the person who built it has left. The developer connecting a tide-summary feature to Claude needs to read those settings back.

Workload Identity Federation for the Claude API needs the issuer URL of the Idira Secure Workload Access (SWA) trust domain, and the Secrets Manager API supplies the value it is derived from. Set `TOKEN` to a Secrets Manager access token, replace `acme` with the tenant subdomain and `prod.example.com` with the trust domain name, and run:

```bash
curl -sS "https://acme.secretsmgr.cyberark.cloud/api/swa/trust-domains/prod.example.com" \
  -H "Authorization: Token token=\"$TOKEN\"" \
  -H "Accept: application/x.secretsmgr.v2+json"
```

The response includes `jwt.discovery_endpoints.oidc_discovery_url`, the OpenID Connect (OIDC) discovery URL. Dropping `/.well-known/openid-configuration` from its end gives the issuer URL that the Claude federation issuer is registered with.